A root-level fix in eval hill-climbing takes one of two typical forms: rewriting the part of the artifact that causes the targeted behavior, or adding the rule or capability that is missing. It is preferred over rewording a single line when improving a Claude-powered app against a fixed eval. A reworded line rarely shifts the score by more than the noise floor, the movement that chance produces, and a change below that floor is kept or reverted largely by luck.